**Glossary: five conversation terms in the Claude Messages API**

**Stateless.** This is the default behavior of the Claude Messages API, and it means that a multi-turn application sends the entire history with every request. Each new turn appends two items to `messages`. The first is an `assistant` message that carries the previous response's `content` array without changes, and the second is the next `user` message.

**Message thread (beta).** A thread lets the Claude API keep the conversation, so that later requests contain only the new messages. Threads are best-effort and short-lived, and an application that uses them still needs its own copy of the conversation.

**Developer-written `assistant` message.** An `assistant` turn doesn't have to come from an earlier response. A request to `claude-opus-5-6` can contain `user` "Hello, Claude", then `assistant` "Hello!", then `user` "Can you describe LLMs to me?", all typed by the developer. The `assistant` message in the middle of that list is not a prefill.

**Prefill.** A prefill is developer-written text in an `assistant` message that is the final item of `messages`. Claude continues from that text, which makes a prefill a way to start a response in a fixed format or to skip a preamble. Claude 4.5 and earlier models accept it as long as they aren't retired on the platform in use. Every other model returns a 400 error.

**Retired model.** Every request to a retired model fails, with or without a prefill. Retirement is specific to a platform. Claude Sonnet 4.5 is retired on Anthropic-operated platforms, while partner-operated platforms follow schedules that they set themselves. Claude Opus 4.5 has a different status on Anthropic-operated platforms: it is deprecated.